Idira Secure AI Agents, the Palo Alto Networks plugin for Claude, is set up by an organization's security team. The team registers each MCP server or database in Idira once. A server or database can come from Idira's curated catalog or from the organization's own environment. After registration, Claude reaches it through the Idira Identity Broker, the plugin's single governed path.